**Confirming that a OneSignal push was delivered**

Checking a OneSignal integration end to end takes four steps: building and running the app, waiting until the first real device subscription registers, sending a real test push, and confirming delivery on OneSignal's side. The final confirmation is server-side. In Claude Code, these steps are performed by the skill named `verify`, which the OneSignal plugin runs after `setup` and `credentials`.